Seeing Anthropic's financial chat app at http://localhost:3000 in a browser takes a running development server, which this command launches:

```bash
npm run dev
```

Before that, the app needs an API key. It is supplied through a file named `.env.local`, placed in the root directory, with the line below:

```env
ANTHROPIC_API_KEY=your_api_key_here
```

The app configured this way is the Claude Financial Data Analyst quickstart.